**`Plugins.Versions.New` and `Plugins.Versions.List` in the Anthropic Go SDK (beta)**

`client.Beta.Organization.Plugins.Versions.New` creates a version of an organization plugin by sending POST /v1/organizations/plugins/{plugin_id}/versions; it takes `anthropic.BetaOrganizationPluginVersionNewParams` and returns `*anthropic.BetaPluginVersion`. `client.Beta.Organization.Plugins.Versions.List` sends GET to the same path, takes `anthropic.BetaOrganizationPluginVersionListParams`, and returns `*pagination.PageCursor[anthropic.BetaPluginVersion]`. In the Anthropic Go SDK both are beta methods, and both expect the plugin ID as the string argument that follows the context.

```go
// newParams: anthropic.BetaOrganizationPluginVersionNewParams
version, err := client.Beta.Organization.Plugins.Versions.New(ctx, pluginID, newParams)

// listParams: anthropic.BetaOrganizationPluginVersionListParams
page, err := client.Beta.Organization.Plugins.Versions.List(ctx, pluginID, listParams)
```